`review-cases/` is the bucket location where Case files arrive under Enterprise Frontier Safeguards (EFS) on Amazon Bedrock. A Case file appears when automated review finds possible misuse, and it lists the flagged transcripts. Whoever holds the bucket, whether the platform or its end customer, should read those transcripts and investigate the Safety Case. The response is due within 7 calendar days of the Case's arrival and is saved as `review-responses/CASE_ID.json`, where `CASE_ID` is the Case's ID.